Teams that lack clear AI policies decide inconsistently about what their agents are allowed to do, which data those agents can access, and who is accountable when something goes wrong. Technical controls depend on those policies, since such controls enforce only what governance has defined. This argument is Anthropic's, and it appears in the discussion of AI governance policies in the guide "Zero Trust for AI agents."